An architecture studio on Claude Enterprise is filling a searchable knowledge base with its designers' Claude conversations and write-ups. The developer's Compliance API script has two gaps: chats held in the unified Claude experience are absent, and designers copy Claude Docs documents into Word by hand.

Two beta additions from October 8, 2026 address these. The Compliance API chat endpoints began also returning chats from the unified Claude experience, in beta for Claude Enterprise organizations. The studio's existing Compliance Access Key works for them, so the script needs no new credential to see those chats and should expect more results from the same endpoints. On the same date, the Compliance API became able to download Claude Docs documents as Word files, also in beta, which lets the script fetch the write-ups in place of the manual copying.